**Decision guide: will Claude for Outlook work with your Outlook setup?**

Claude for Outlook, the add-in that brings Claude into the Outlook inbox and calendar, depends on both your mailbox and your Outlook client. Answer these questions in order.

**1. Where is the mailbox hosted?** Exchange Online through Microsoft 365 is required. If your mailbox is on Exchange on-premises, it is not supported.

**2. Is it a Gmail, Yahoo, iCloud, IMAP, or POP account that you added to Outlook?** None of these accounts are supported by Claude for Outlook. According to Microsoft, Outlook on Windows does not support add-ins on them.

**3. Which client do you use?**

| Client | Status |
|---|---|
| Outlook on the web | Supported |
| New Outlook on Windows | Supported with a Microsoft 365 subscription |
| Classic Outlook on Windows | Supported with a Microsoft 365 subscription |
| Outlook on Mac | Supported with a Microsoft 365 subscription and macOS 13.3 or later |
| Outlook 2016 or 2019, perpetual or volume-licensed | Not supported |
| Outlook on iOS or Outlook on Android | Not supported |
| Outlook 2021 or 2024, perpetual or volume-licensed, including Office LTSC | Not tested by Anthropic |

**4. Is your Mac on a macOS version earlier than 13.3?** Use Outlook on the web in a current browser instead of Outlook on Mac.

The 2021 and 2024 editions have a different status from the 2016 and 2019 editions: Anthropic has not tested the add-in with the newer pair, whereas the older pair is explicitly unsupported. If you run a 2021 edition, note also that Microsoft ended support for Office 2021 and Office LTSC 2021 on October 13, 2026.